**Keeping the conversation going during a long build**

A build or test that needs more than ten minutes, or one you'd rather not sit through in silence, calls for a particular session setup in Claude Code's experimental Code Mode, where Claude scripts tool calls in JavaScript. Launch the session in auto or `bypassPermissions` permission mode. Claude can then leave the code working for as long as two hours and still respond to your messages. Claude Code calls this background code.